The citations capability launched in the Claude API on January 23, 2025. With it, Claude can give source attribution, which means indicating where a piece of information came from. A second change shipped on the same date: the Messages API gained support for two kinds of documents, namely plain text documents and custom content documents.